**Our team lead wants a developer without the admin role to handle organization changes from Anthropic's `ant` CLI. Can't they just request more scope when they log in?**

No. The scope for organization management is `org:admin`, and signing in with it requires the admin role in your Claude Console organization. The two kinds of sign-in differ in reach. A regular `ant auth login` works inside one workspace. An admin sign-in, one that carries `org:admin`, can make changes across the entire organization. Your developer's regular sign-in stays limited to its workspace, so the organization-wide work has to be done by someone who holds the admin role and signs in like this:

```bash
ant auth login --profile admin --admin
```